**In PHP, where does the `server-side-fallback-2026-07-01` header go? Do I set it by hand?**

The Anthropic PHP SDK takes it as a named argument called `betas`, an array of beta header values on the beta messages call. This header belongs to server-side refusal fallbacks, the opt-in beta feature that names another model for a request that Claude Fable 5.2 refuses. It is sent alongside `fallbacks`, which lists `claude-opus-4-8` as the fallback model:

```php
$message = $client->beta->messages->create(
    model: 'claude-fable-5-2',
    maxTokens: 16000,
    messages: [['role' => 'user', 'content' => 'Review this deployment script.']],
    fallbacks: [['model' => 'claude-opus-4-8']],
    betas: ['server-side-fallback-2026-07-01'],
);
```

Note the path `$client->beta->messages`, since both arguments go on the beta call.